**My MCP client assumes every successful `prompts/get` response has messages in it. Is that safe?**

That assumption breaks on Model Context Protocol (MCP) version 2026-07-28. A successful response, `GetPromptResultResponse`, has `jsonrpc: "2.0"`, an `id` and a `result`, and the `result` can take two forms. One is `GetPromptResult`, which holds the prompt's messages. The other is `InputRequiredResult`, which the server sends to indicate that additional input is needed before the request can be completed.

```ts
interface GetPromptResultResponse {
  jsonrpc: "2.0";
  id: RequestId;
  result: InputRequiredResult | GetPromptResult;
}
```

Read the result's `resultType` field to decide how to parse it. A finished prompt shows `"complete"`, and a request for more input shows `"input_required"`. An `InputRequiredResult` must contain at least one of `inputRequests` or `requestState`.